Windsor.ai for Paid Media, a plugin in the Claude marketplace, lists two campaign-building uses among the things people do with it. One is building Google Ads Search campaigns, covering everything from keywords to ads and sitelinks. The other is launching Meta Ads campaigns, and the listing names four goals for them: sales, leads, traffic or messages.